# Unified Claude and the path to adopting it

Unified Claude is the experience in which chat and Cowork come together as one. For organizations making this move, Claude Academy offers a collection titled "Move your organization to unified Claude." Its audience is three groups: Enterprise Owners, admins and security teams. The collection covers the whole span of the move, beginning with a first read about the change and ending with a full rollout.

The move is divided into four stages, which run in this order:

1. **Understand the change**
2. **Review security**
3. **Set up and pilot**
4. **Roll out to everyone**

The first two stages deal with information and a decision. The organization learns what will be different once chat and Cowork share one experience, and then security is reviewed. The last two stages put unified Claude in people's hands, first on a small scale and then across the whole organization.

An Enterprise Owner who has just heard about unified Claude therefore begins at stage one. The pilot is the third stage, reached after the change has been understood and security has been reviewed, and the rollout to everyone comes last. Admins and members of the security team can use the same four stage names to say where their organization currently stands in the move.